Thinking blocks and request settings are treated differently when a refused Claude Message Batch request moves to a second model. A refused request is one whose result came back `succeeded` with the stop reason `refusal`. Any thinking blocks in its message history can stay where they are. The settings cannot be assumed to carry over: they must fit the second model, so the developer checks them and changes those that do not fit before resending.